The Claude Code security review GitHub action creates a consistent security review process across an entire team. Once installed and configured, it triggers automatically on each newly opened pull request, which ensures that code is checked for vulnerabilities before merging. A team should still treat the action as a complement to its manual code reviews and existing security practices, not as a replacement.